**Sending a file that sits outside your working folders**

A file located outside the working folders triggers a prompt from Claude Code before it goes to a connected app. Auto mode does not remove that prompt, nor does setting the connector tool to Always allow; bypassing permissions is the exception. For a file stored beyond your home or temporary folder, file transfers with connectors (beta) need one more step beforehand: add the folder containing the file with `/add-dir`.